At a publishing house, a handful of editors have found work that only Claude makes practical for them, while the rights, marketing and production teams barely use it. Tomás, the operations lead, wants that work to spread beyond the early adopters.

Anthropic described this step in October 2026, noting that in many organizations members have identified the unique work Claude can unlock and that the next step is expanding it to every team. It presented three Claude Enterprise features for the purpose. Smart reports show what that work is and where it is happening. In-app surveys capture members' feedback about how Claude is enabling them to do new work. Pooled group budgets let admins set one shared budget per team. Tomás can use the first to find the work, the second to hear from the people doing it, and the third to fund each team.